**Streaming input sessions after an error result**

A streaming input session in the Claude Agent SDK stays alive when a query ends on an error result, and you can keep sending messages to it. The exception is a session crash, after which it does not continue. TypeScript has one more behavior to handle: the loop over `query()` in a streaming input session throws when the last response ends in an error result. Put that loop in a try block if later code has to run.